**Annotating a tool result for the auto mode classifier**

An application on the Claude Agent SDK can pass the auto mode permission classifier a brief note on what a tool call produced. The feature is in the TypeScript SDK, needs TypeScript Agent SDK v0.3.236 or later, and is returned from a `PostToolUse` hook, which fires once a tool call succeeds. Its length is capped, and it is synchronous-only. Anything the note relays as a user's statement may count as user intent, because the hook executes inside the application's own process. The `hookSpecificOutput` field for the note is `classifierContext`.